**How a `read_skill` call is routed**

`read_skill`, the skill-loading tool in the illustrative host sketch of SEP-2640 (Model Context Protocol Skills Extension, created 2026-04-23), is routed by the skill's origin. The host application looks up the `server` and `uri` pair in its skill registry. A filesystem skill is then read from disk. An MCP skill is fetched from its originating server with `resources/read` at the moment of the call and no earlier, unless the host's cache already holds a verified copy.